**Q: Python snippet to confirm a pause finished and see which sessions the agent has? Self-hosted Claude Managed Agents server.**

In a terminal that points at your server, retrieve the agent with the Python SDK, read its status from the dictionary form, and list the sessions:

```python
client = Anthropic()

agent = client.beta.agents.retrieve("agent_local_011CYm1BLqPXpQRk5khsSXrs")
print(agent.to_dict().get("status"))

for session in client.beta.sessions.list(agent_id=agent.id, include_archived=True):
    print(session.id, session.environment_id, session.status)
```

Rerun it until `status.type` is `paused`, which usually happens within 30 seconds. The list is complete only for an administrator, so other callers may see fewer sessions than the agent has. A `paused` status reflects the server's records of the agent's own sessions, and some work can continue, so look at the running containers or pods too.